The `/model` command and the model environment variables select which model answers in Claude Code, and this choice is configured separately from a gateway, whose job is routing model API requests. Claude apps gateway, Anthropic's self-hosted gateway, can put bounds on the selection through `availableModels`, an allowlist that is set per group.